**The developer's sign-in request**

The sign-in request is the inner half of sign-up from a connector, a flow in the beta of signing in with Claude. The developer sends it, and its destination is `auth.claude.com`. Its job is to establish who the person is. It takes place within Claude's request, the separate outer request that asks the developer's authorization server for account access. The person grants approval for the sign-in request on Claude's approval page.